Does asking Claude to answer without reasoning first keep a request eligible under Anthropic's data handling terms? For calls to `/v1/messages` that carry `thinking` with an off value, for instance `"between_tools"` on Claude Sonnet 5.5, the retention status is "Eligible." An exception is attached, in that Covered Models are subject to restrictions. The status in question is zero data retention, as listed for the Messages API feature of turning off thinking.